**Design note: why tool changes travel as messages in the Anthropic Python SDK tool runner**

Editing the `tools` param partway through a conversation misses the prompt cache for everything sent up to then. The `inline-tools-2026-09-15` beta avoids this by sending a tool change as a message. In the runner returned by `client.beta.messages.tool_runner()`, `runner.add_tools()` and `runner.remove_tools()` produce that message, and `tools` goes out on every request exactly as first passed. The caller supplies `betas=["inline-tools-2026-09-15"]`, since the runner doesn't.

**Placement.** Changes made while one message is being handled are grouped, in order, into one `role: "system"` message that follows that turn's tool results. Changes made before iterating come after the initial messages. A `pause_turn` turn is returned as it came, so the changes leave with the request after it. Anything still waiting when the run ends is never sent.

**The route to avoid.** Changing `tools` through `set_messages_params()` misses the cache and hands the runner no new function tool. A call to a tool added or taken out that way is answered "not found", though a tool given back as its definition still runs. A runner created without `thread=False` keeps its conversation in a message thread, and it raises `AnthropicError` because the definitions sent cannot change during the run.

**Known gap.** Compaction (`compact-2026-09-04` beta) replaces messages with a summary. In rare cases the compaction response has no `tool_changes` even though the summarized messages added or removed tools. The model falls back to the original `tools`, and the runner doesn't detect this. Repeating the `add_tools()` or `remove_tools()` call after that compaction restores the change.